**Q: If I disable one of the browser toolset's members, say `javascript_exec`, does the model still see it and just get told not to use it?**

No, a disabled member is taken out of the schema. When a request to the beta Claude Messages API declares `browser_toolset_20260801`, the model is served the browser family's tool, and any members that you disabled through `configs` are removed from that tool's schema first. Members are the individual parts of the family, such as `javascript_exec`, `file_upload` or `close_tab`.

The `configs` field sits on the toolset's single `tools[]` entry and holds overrides keyed by member name. Disabling `javascript_exec` is therefore done under the `javascript_exec` key, and members whose keys you leave out keep their defaults.